**Q: Per-user spend for a skill adds up to less than the skill's overall number for the same dates. Did I lose a page of results?**

Not necessarily, as the gap can appear in complete results. When you use `group_by[]` or `filter[]` on the Claude API's Get Skill Usage endpoint, both `estimated_overage_spend` and `attributed_list_price` can total below the ungrouped value for the same skill over the same date or range. Those cuts exclude spend attributed to a member–skill pair that has no counted usage on that day.

```
GET /v1/organizations/analytics/skills?date=2026-07-01&group_by[]=user_id
```

In this request, each row's `estimated_overage_spend` is that user's own attributed spend. Access requires a Claude Enterprise plan and an API key with the `read:analytics` scope.